**`--callback-url <url>` (MCP Inspector CLI and TUI)**

`--callback-url <url>` sets the redirect URI that the MCP Inspector's CLI and TUI clients send to the OAuth authorization server. The default is `http://127.0.0.1:6276/oauth/callback`, and the fallback is `MCP_OAUTH_CALLBACK_URL`, which the experimental `mcpdo` connection client also reads. The host must be loopback: `localhost`, `127.0.0.1`, any other `127.x.x.x` address, or `[::1]`. The restriction exists because the local callback listener receives the authorization code over plaintext `http`. Other hosts are rejected, and no flag lifts the rule.